`routes` is the map in an MCP tunnel's proxy config that ties subdomains to MCP servers. MCP tunnels on Claude Platform, which are in research preview, connect Claude to MCP servers on a private network. Each key under `routes` is a subdomain name, and each value is the URL of the upstream MCP server, meaning the server that the proxy forwards traffic to. The quickstart's `config/mcp-proxy.yaml` has a single entry:

```yaml
routes:
  echo: http://hello-mcp:9000
```

Here the key is `echo`, and the upstream is the sample container `hello-mcp` on port 9000.